Claude Code in the terminal can end up accepting settings that didn't come from Anthropic, in place of what the organization configured in the Enterprise Admin Console. An administrator has to address this with controls outside Claude Code, since nothing else limits it. The mechanism is interception by the developer: they route Claude Code's traffic through a proxy and certificate authority of their own, and that proxy responds as though it were Anthropic.